A ceramicist who sells her pottery on her own wants her bookkeeping to be something she can handle from Claude rather than a separate chore. While browsing for an accounting add-on, she comes across stub, a plugin listed in the Claude marketplace on claude.com. Its listing describes it in five words: "Super simple AI native accounting." That wording is the listing's own description of the product.

The stub page is at https://claude.com/marketplace/plugins/stub. It has an "Add to Claude" link, which opens in a new tab, and below the description it names the tools that the plugin provides, among them `create_account`, `create_bank_account`, `add_journal_line` and `attach_file`. Reading that list gives her a first idea of the accounting work that stub covers before she adds it.